**Three places an `ant__` tool blocks session creation**

The `ant__` prefix on a custom tool's name causes Claude Managed Agents (beta) to refuse a new session with a 400 error when the tool is found in any of these places:

- on the session's agent, after any overrides
- on an agent in the `predefined_agents` list of `subagents`
- on an agent in the `predefined_agents` list of `workflows`

Java and PHP write the list as `predefinedAgents`, while C# and Go write `PredefinedAgents`. Sessions that already exist aren't affected.